Maintaining a row 10 placeholder in the Compliance API's daily Security posture check involves one routine step and one replacement. The placeholder represents an attestation that the endpoint shows but no stored activity matches. Every run that shows the attestation refreshes the placeholder's `status` and `state`. Once the Activity Feed delivers an activity with a `created_at` equal to the placeholder's `attested_at`, that real activity takes over and replaces it. Compare the two fields as times, not strings.